The geometry estimate contract in the claude-for-manufacturing plugin must be hand-authorable. Where Fusion, the contract's CAD backend, is not connected, an estimator can type the feature list from the drawing into the same shape, and the `quote-build` hours step runs on it exactly as it would on a generated estimate. Two design choices follow from this: every model-only field may be null, and the required core is limited to what a person reading a print can fill in.